# Self-test: SDK differences in the Claude tool runner

The tool runner is a beta feature of the Claude API SDKs that executes tool calls and keeps conversation state. These five questions cover places where the language matters.

**1. A Ruby developer passes an array of messages to `feed_messages`. What is wrong?**
The method takes a splat of messages, not an array. A correct call that injects a follow-up is `runner.feed_messages({role: "user", content: "Also check Boston."})`.

**2. What does TypeScript code check before looping over the value returned by `runner.generateToolResponse()`?**
It checks `toolResultMessage && typeof toolResultMessage.content !== "string"`. Inside the loop, a block counts as a failed tool when `block.type === "tool_result" && block.is_error`.

**3. Can a C# loop inspect a tool result before Claude gets it?**
No, the C# runner exposes no such hook. To decide what an error says, throw `BetaToolError` in the tool body. The runner produces a `tool_result` with `is_error: true` carrying the content you gave it.

**4. Compaction shortens a long conversation. Which helper requests it on demand in each language?**
Python uses `compact_before_next_turn()` and Ruby uses `compact_before_next_turn`. TypeScript, Java, and PHP use `compactBeforeNextTurn()`. C# and Go use `CompactBeforeNextTurn()`. The runner then compacts ahead of its next turn. The call requires a beta header, and it can't work while the runner's `context_management` parameter contains a `compact_20260112` entry.

**5. How do you create a tool runner in the Rust SDK?**
You can't, because the Rust SDK has none. Rust code uses the manual tool-use loop, handling tool calls, tool results, and the conversation itself.